A developer running a session on Claude Managed Agents who wants the working model to get plans and corrections from a frontier model gives that session an advisor. Someone sending requests to the Claude API reaches the same arrangement by including one extra tool in the request, and Claude Code users have support for it too. The arrangement is the advisor strategy, in which a smaller model runs the loop and escalates on demand. The tool behind it is the advisor tool, a beta feature.